`PageBreak` inserts a manual page break in the `docx` JavaScript library, and it must always be wrapped in a Paragraph. The `docx-js.md` tutorial of the resume-generator demo (anthropics/claude-agent-sdk-demos) calls this critical, because a standalone `new PageBreak()` produces invalid XML that Word cannot open.

```javascript
// Wrong
new PageBreak()
// Correct
new Paragraph({ children: [new PageBreak()] })
```

As an alternative, setting `pageBreakBefore: true` on a Paragraph makes that paragraph begin on a new page.